**Environment lookup order in Claude Tag**

Claude Tag's environment lookup decides which environment (setup script, environment variables and network access level) a new Slack channel session runs on. Claude takes the first one it finds:

1. The channel's **Environment** setting
2. A workspace channel rule matching the channel's name
3. The workspace's **Environment** setting
4. A channel rule for all workspaces matching the name
5. The **Environment** setting on the organization-wide **Slack** page
6. The organization's default environment

Steps 2 and 4 are skipped in conversations that don't use rules, such as Slack Connect channels, and when a rule would replace a self-hosted environment that's limited to some members or deleted.